**Web fetch toggles: two cache levels invalidated**

Enabling or disabling web fetch between Claude API requests invalidates two levels of the prompt cache. The cache is ordered `tools` → `system` → `messages`, and the levels lost are `system` and `messages`. The direction of the switch makes no difference. By comparison, modifying a tool definition goes further and invalidates all three levels, while changing `tool_choice` invalidates only the messages cache.